Getting a bearer token (an Amazon Bedrock API key) for Claude in Amazon Bedrock starts with deciding on its type. If a short-term token is wanted, there are two routes, because one of AWS's token generator libraries can produce it as an alternative to the console. The place that handles either type, long-term included, is the Amazon Bedrock console.